**Q: I'm editing a deck in Claude Slides and pressed the Right arrow to see the next slide, but a rectangle slid sideways instead. How do I actually change slides?**

Press Escape first. When an object is selected in the Claude Slides editor, the arrow keys move that object rather than changing slides. Once nothing on the slide is selected, the Right arrow or Page Down takes you to the next slide, and the Left arrow or Page Up takes you to the previous one. These keys are the same on Mac and Windows.

If you use a screen reader, you'll hear the new slide's number and title each time the slide changes.